**Making changes in Sentry through Claude**

Creating a team, a project or a DSN in Sentry corresponds to the tools `create_team`, `create_project` and `create_dsn`. Changing a project or an issue corresponds to `update_project` and `update_issue`. Projects are therefore the one kind of object that has both a create tool and an update tool in this set. These five tools come with the Sentry connector, which is listed in the Claude marketplace on claude.com.